Reading the code does not establish that a Claude API loop is hitting its prompt cache; the usage data does. A healthy loop, once warm, reads most of its input from cache and writes only about one new turn per request. In usage terms, `cache_read_input_tokens` far outweighs `input_tokens`, while `cache_creation_input_tokens` stays near a single turn's size. Writes as large as the full conversation signal a problem. Each prompt-assembly change warrants another look at these fields.